**`/review <pr>` after Claude Code 2.1.202**

`/review <pr>` went back to being a fast, single-pass review of a pull request in Claude Code 2.1.202, dated July 6, 2026. The release directed anyone who wanted the multi-agent review to a different command, which takes an effort level and a pull request number:

```
/code-review <level> <pr#>
```